Dele, a graduate student, gave Claude Code an objective that depends on a simulation running in the background for many hours. Status checks every half hour felt excessive, and he also wants the objective to still be there when he reopens the session tomorrow.

Claude Code 2.1.239 changed `/goal` on both counts. Repeat check-ins on long-running background work back off: 30 minutes, then 1 hour, then every 2 hours, instead of repeating every 30 minutes. Resuming a session from the resume picker also restores its active goal:

```bash
claude --resume
```

Dele picks his session from the list, and its goal is active again. A later version, 2.1.246, added a limit: idle sessions start at most three check-ins on long-running background work per goal, and the user's next message allows three more.